Twenty is the largest number of entries a coordinator agent can have on its delegation roster in Claude Managed Agents multiagent sessions (beta). A developer who wants several copies of the coordinator working on independent changes adds a single `self` entry, since at most one is allowed, and the coordinator spawns it repeatedly. The same reuse applies to any other rostered agent. These entries go in `subagents.predefined_agents` inside the agent's `multiagent` field.